**The self-hosted Agent Proxy's listener and internal network rules**

The listener of Claude Code's self-hosted Agent Proxy is where runners, which run the sessions, connect to the proxy. A broad rule that allows internal traffic can open that listener to the whole network. Limit the rule to the runners' real source range, meaning the addresses that the runners actually connect from. A too-broad internal rule is one of the problems that often go wrong in an Agent Proxy setup.